**Q: There's a typo in a tool description that I defined in a system message ten turns ago. Can I just fix it in place? It's only tool config, after all.**

Don't edit it in place if you want the thinking to keep verifying. With the Claude API beta `inline-tools-2026-09-15`, a `role: "system"` message that defines a tool becomes part of the conversation history once sent. The preserved-thinking prefix check tests whether the conversation before a replayed `thinking` block is unchanged, and rewording or deleting that definition message counts as an edit just like altering any other message.

Correct the typo by appending: add a new `role: "system"` message with a `tool_addition` under the same name and the corrected definition. It replaces the tool from that point on, and the old message stays where it is.